**So my simple questions convert to SQL just fine, but I'm starting to get hairy ones that need several operations at once. Is there a prompting trick for Claude that helps with those?**

Try chain-of-thought prompting, which encourages the model to break a complex problem down into steps. The Claude Cookbook guide "Text to SQL with Claude" (September 23, 2024) introduces it after few-shot examples for this situation. For Text to SQL, the task of converting a natural language question into a SQL query, the guide says it can help with more complex queries that require multiple operations or careful consideration of the database schema.

In the guide's Python code, which calls `claude-sonnet-5-5` through the Claude API, the prompt uses XML tags: it asks for an explanation of the thought process within `<thought_process>` tags and then for the query within `<sql>` tags.